**`https://zoom.us/oauth/token` for WebSocket connections**

`https://zoom.us/oauth/token` is the URL that issues the Server-to-Server OAuth access token used for a Zoom WebSocket connection. The Zoom plugin's `setup-zoom-websockets` skill POSTs form-encoded `grant_type=account_credentials` and `account_id` to it, authenticates with a Basic header holding base64-encoded `CLIENT_ID:CLIENT_SECRET`, and reads `access_token` from the response.

```javascript
async function getAccessToken() {
  const credentials = Buffer.from(`${CLIENT_ID}:${CLIENT_SECRET}`).toString('base64');

  const response = await axios.post(
    'https://zoom.us/oauth/token',
    new URLSearchParams({
      grant_type: 'account_credentials',
      account_id: ACCOUNT_ID
    }),
    {
      headers: {
        'Authorization': `Basic ${credentials}`,
        'Content-Type': 'application/x-www-form-urlencoded'
      }
    }
  );

  return response.data.access_token;
}
```